The "Chat with a book" use case in Anthropic's prompt caching announcement used a 100,000-token cached prompt. Prompt caching stores frequently used context between API calls to Claude. Anthropic reported that latency, measured as time to first token, was 11.5s without caching and 2.4s with it, a change of -79%, and that cost fell by 90%.